**Keeping scheduled tasks away from a Microsoft 365 tool**

A scheduled task running in the cloud might pause for approval, or complete with a tool left unused, when a Team or Enterprise organization has set that tool in Claude's Microsoft 365 connector to **Always ask**. That limit therefore isn't the way to exclude a tool from scheduled work. The setting that keeps scheduled tasks from using it is **Blocked**, which also means Claude can't use the tool through this connector for any member.